**Claap is a call recorder, so Claude only knows what was said in meetings. Have I got that right?**

No, email is covered too. Claap records calls and also syncs emails, and the Claap plugin in the Claude marketplace lets Claude answer questions across that synced email. The result, in the words of Claap's listing, is that "deal context is not limited to what was said out loud." A question about a deal can therefore draw on written exchanges as well as recorded conversations. The plugin's tool list includes `get_email` next to recording tools such as `get_recording`.